**We've hooked up several MCP servers and a few memory files, and I want to know which ones are eating the context window. Can the TypeScript Agent SDK itemize that?**

It can, through two arrays on `SDKContextUsage`, the structured `/context` report (exported in v0.3.232 and later):

```typescript
mcp_tools: { name: string; server_name: string; tokens: number }[];
memory_files: { path: string; type: string; tokens: number }[];
```

An `mcp_tools` entry covers one MCP tool. Its `name` is the wire name, for example `mcp__linear__create_issue`, and `server_name` lets you group tools by server. A `memory_files` entry covers one loaded memory file, identified by `path`, with `type` holding a source label such as `Project` or `User`. Both report their size in `tokens`.